A construction-equipment rental firm wants the pod linking Claude to its availability server to talk to that server and little else. The developer has begun drafting firewall rules by hand.

The Anthropic Helm chart for MCP tunnels on Claude Platform (research preview) already has NetworkPolicy settings for this. Inbound traffic to the proxy pod is denied out of the box through `networkPolicy.ingress.enabled: true`. Restricting outbound traffic is an additional step:

1. Set `networkPolicy.egress.enabled: true`.
2. Fill `networkPolicy.egress.mcpServers` with pod label selectors or CIDR ranges that cover every upstream MCP server, here the availability server.

The pod's `cloudflared` container also has to reach the tunnel edge. That traffic does not belong in the `mcpServers` list; it is permitted through its own value, `networkPolicy.egress.cloudflaredEgressCIDRs`. Apply the edited `values.yaml` with `helm upgrade`, pinning `--version`.